Priya maintains a desktop app that embeds Zoom meetings, and her team is planning a round of routine dependency updates. She wants to know whether those updates carry any particular risk for the meeting feature. The partner-built Zoom plugin in the GitHub repository anthropics/knowledge-work-plugins addresses this in its Electron Meeting SDK skill, on a troubleshooting page titled Version Drift. Its warning is short: "Electron SDK integrations are sensitive to dependency drift." Drift here means change in the components the integration depends on, such as the Electron runtime or the Meeting SDK wrapper package. For Priya's update round, the page's control strategy applies: pin tested Electron and SDK versions, keep a compatibility matrix in the project docs, rebuild and smoke test on every runtime change, and run callback and error-code regression tests.